**Doing a cost estimate for Claude Sonnet 4.6 on Google Cloud. How much extra do I add if we don't use the global endpoint, and why is there a markup?**

Add 10 percent. On Claude Models on Google Cloud (Google managed), both multi-region endpoints (`"us"`, `"eu"`) and regional endpoints (for example `"us-east5"`) cost 10 percent more than global endpoints. The premium applies to Claude 4.5 and later models, which includes Claude Sonnet 4.6. Usage priced at $100 on the global endpoint would come to $110 on either of the other types.

For regional endpoints, the premium reflects the infrastructure costs of dedicated regional capacity. Google Cloud invoices you for this service, and the prices are on its Generative AI pricing page.